Mei maintains a shared text file of prompts for her marketing department. Last month a colleague edited the tone rules, the copy got worse, and nobody could restore the earlier wording. She also keeps gluing the brand rules and the reporting rules into one giant prompt whenever a task needs both.

Custom skills for Claude address both problems. A custom skill is a package of an organization's own instructions and files that teaches Claude a workflow. Skills offer version control, so changes are tracked and Mei can roll back if an edit goes wrong. They are also composable: several skills can be combined for a complex task, so brand rules and reporting rules can each be a separate skill and still be used together on a branded quarterly report. The skills that her department builds remain private to her organization.